Omar edits video on a MacBook whose drive is nearly full, and he uses Claude Code to script batch renames. He installed it through Homebrew and upgrades faithfully with `brew upgrade claude-code`. Free space shrinks a little after each upgrade, and he has begun hunting for large files by hand.

The explanation lies in how Homebrew behaves: after an upgrade, it keeps the old versions on disk. Each Claude Code upgrade therefore leaves an earlier version behind until it is cleared away. To reclaim that disk space, Omar runs:

```bash
brew cleanup
```

This is a periodic chore rather than a one-time fix, because later upgrades leave old versions again. It applies to Homebrew installations of Claude Code, whichever of the two casks (`claude-code` or `claude-code@latest`) is installed.